The content-strategy skill in Anthropic's Small Business plugin keeps a sales-CSV path, a way to build the sales brief from a CSV file of sales data. Adding Shopify and Stripe as data sources did not remove or alter this route. The skill's "More sources" reference file states it directly: "The sales-CSV path still produces the same brief." This fits the plugin's README, which says every skill still works with no tools connected, for example from a CSV export.